**Q: I've used plenty of presentation tools. What are the editing shortcuts in Claude Slides for duplicate, formatting, undo, and zoom?**

On a Mac, Claude Slides uses these keys, and Windows swaps Ctrl for Cmd:

- Cmd+D duplicates the object. When focus is in the list of slide thumbnails, it duplicates the slide instead.
- Cmd+B, Cmd+I, and Cmd+U apply bold, italic, and underline on a text box.
- Cmd+Z undoes, and Cmd+Shift+Z redoes. Windows also accepts Ctrl+Y for redo.
- Cmd+Plus zooms in, Cmd+Minus zooms out, and Cmd+0 fits the slide to the window.

So on Windows, for example, Ctrl+D duplicates and Ctrl+0 fits to the window.